Locating a survey form, looking at it unchanged and getting its live link are three separate steps in Jotform's Survey Builder plugin for Claude. Browsing or searching for forms uses `find-surveys`. Previewing a single selected survey without altering it uses `show-survey`. For the live link, the plugin directs users to `share-survey`.